A large share of an agent session's cost can come from subagents, the helper agents to which the main model passes work. For Claude Fable 5.2, the amount of that delegation varies with your harness (the software around the model) and your tasks. Where an agentic coding product uses prompts that encourage handing work off, the model does so readily. Check this behavior, and set expectations for subagents, when moving prompts to Claude Fable 5.2.